The API, the command-line interface (CLI) and the Model Context Protocol (MCP) are the three paths that Anthropic describes for connecting agents to external systems. Its view, stated on April 22, 2026, is that in practice mature integrations will ship all three. Each has a role: the API is the foundation, a CLI serves local-first environments, and MCP serves cloud-based agents.